**`Enter` and `s` in Claude Code's `/effort` slider and `/model` picker**

The `/effort` slider and the `/model` picker let you choose how long an effort level lasts when you set `low`, `medium`, `high` or `xhigh` in an interactive Claude Code session on your machine. `Enter` saves the level as your default, and so does typing a level after `/effort`. Pressing `s` applies it to this session only, which requires Claude Code v2.1.257 or later. Saved levels are stored per model under the `modelSettings` key in your user settings, so each model keeps its own.